Getting new validation code out to repositories that pin it by commit SHA takes more than a merge. Once the changes land on `main`, the maintainer records the merge commit's SHA by running `git rev-parse HEAD` and puts a tag on that commit. Next, the README's usage block gets its "current SHA" line updated. The fifth and last step is a set of pull requests to the consuming repositories, each bumping the SHA they pin. This is the release procedure for validate-plugins, the GitHub Action in `anthropics/claude-plugins-community`.